**Authenticating an approval with a Bearer header**

To prove who is approving a member's pending spend limit increase, the example curl request passes the key from the `ANTHROPIC_API_KEY` environment variable as `Authorization: Bearer $ANTHROPIC_API_KEY`. Because the body is JSON, it adds `Content-Type: application/json`, and it includes `anthropic-version: 2026-10-21`. These headers accompany a POST to `/v1/organizations/spend_limit_increase_requests/{spend_limit_increase_request_id}/approve`, the Claude API endpoint named Approve Spend Limit Increase Request.